A state budget analyst is trying to understand why the technology department always seems behind. Is there simply too much work, or is something else holding the teams up?

Anthropic offers one diagnosis on the page for its webinar "Claude Code for State and Local Governments." It argues that state and local agencies have no shortage of engineering work. What they lack, in Anthropic's view, is engineers who understand the systems they inherited.

The page gives three examples of such inherited systems. Benefits eligibility runs on COBOL. Permitting runs on aging .NET. Tax and DMV systems were written by people who "retired two budget cycles ago." Anthropic's answer in the webinar is Claude Code, its agentic coding tool, which it says can read and explain an undocumented system.